**Where are the undo steps?**

The project owner at a translation agency ran a few commands months ago so that Anthropic could verify the agency's Google Cloud project. She now wants to reverse them, and has been scrolling through old chat messages to work out what she ran.

There's no need to reconstruct it. In Anthropic's Verification Portal, each linked cloud account has its own page, and the instructions for removing verification access appear there under **How to revoke**. For a Google Cloud project, that access is read-only access to the project's basic details and its IAM policy. She can remove it whenever she likes.

Two consequences are worth knowing first. The project remains linked after the access is revoked. And, as with an AWS account, a Google Cloud project whose access was revoked can't be refreshed until she grants the access again.